An evaluation dataset, in prompt evaluation for Claude, is the collection of inputs that get fed into the prompt being tested. Each entry supplies one input, and running the prompt on these inputs is how its performance is checked. In the Claude Academy course "Claude with Google Cloud's Vertex AI", the entries are task descriptions, such as a request for a Python function that extracts the AWS account ID from an ARN, and each is inserted into the prompt template.